**Champion Kit plugin (`champion-kit`)**

The Champion Kit plugin, installed as `champion-kit`, is a Claude Code plugin that supplies commands and routines for Claude Code champions. Its division of labor is stated in its README: Claude does the prep on the champion's real repo, and the champion stays in charge of what gets used. The plugin builds on the public Claude Code champion kit. On top of that it adds the kit's own steps of AI adoption and its own plays, and neither of those additions is part of the Claude Code docs.